**How does the isolved connector for Claude sign in, and what data can it reach?**

The isolved People Cloud connector for Claude authenticates via OAuth, an authorization protocol. Its reach is tied to your role: the listing in the Claude marketplace says that it only accesses data your role is authorized to see. Connecting through Claude therefore does not widen what you are permitted to view. What the connector can do is also not identical everywhere, because its capabilities vary based on your organization's isolved configuration and the services that are enabled. Someone at another company may find a different set of functions available than you do.